**Turning Claude off everywhere in Slack**

Shutting Claude off in all Slack channels and in direct messages takes one Claude Tag control. The channel-level switches aren't enough for this, because members who have connected a Claude account can still message Claude directly when those are off. Open `claude.ai/admin-settings/claude-tag` and turn off the switch at the very top of the page, which is named **Enable Claude Tag in Slack**.